Take a support bot on Claude Haiku 5.5 that only adds new messages, resends an identical system prompt and offers the same tools on each Claude API request. Provided that nothing alters those three parts indirectly either, its earlier `thinking` blocks keep matching their conversation and no work is needed. A bot that changes any one of them, meaning earlier turns, system prompt or tool list, is the case that calls for a preserved-thinking migration.